The post-update summary of the integration-management skill, in Anthropic's corporate-legal plugin, is shown after any Mode 4 update to the post-closing integration tracker. It gives the number of items updated, each status change from old to new, and any new flags. The skill's template is below, where PA means purchase agreement:

```
Updated [N] items.

Changes:
  CON-003 Salesforce: not_started → obtained
  W-014 Entity rationalization: in_progress → complete

New flags:
  CON-007 [Counterparty]: refused — PA obligation may be unmet. Consider:
  outside counsel review of indemnification claim. ⚠️
```